**Requested permissions when authenticating a custom connector**

The permissions request shown while authenticating a Claude custom connector reflects what the remote MCP server advertises. Claude asks for those advertised permissions, so the list can be broader than the tools a user plans to use. The server is able to narrow it. Users should review the requested permissions carefully, limit the scopes when possible, and deny access if the permissions seem unnecessary.